**What happens if my Claude Code mod returns `deny` from `tool.call` after the tool has already run?**

Claude doesn't get the result. At the `tool.call` event, a `deny` returned after `next` has resolved withholds the tool's result from Claude:

```javascript
on('tool.call', { tool: 'Bash' }, async ($, e, next) => {
  await next(e)
  return { deny: 'The output is withheld.' }
})
```

Here `await next(e)` lets the tool run and waits for its result, so the late `deny` affects what Claude receives. To stop a command from running in the first place, return the `deny` without calling `next`.